Someone who wants to manage scheduling and look up meeting recaps from inside Claude can find a marketplace plugin for that purpose. Its tagline reads "Manage scheduling and access meeting recaps," and its description invites users to "Schedule smarter and stay on top of meetings." The plugin is Calendly, and it is installed through the "Add to Claude" link on its Claude marketplace page.